The dcf-model skill from the model-builder plugin of Anthropic's financial-services repository has Claude build unlevered free cash flow in a set order. Taxes, computed as EBIT times the tax rate, come off EBIT to give NOPAT, the Net Operating Profit After Tax. Depreciation and amortization is added back as a non-cash expense, while capital expenditure and the change in net working capital are deducted:

```
EBIT
(-) Taxes (EBIT × Tax Rate)
= NOPAT (Net Operating Profit After Tax)
(+) D&A (non-cash expense, % of revenue)
(-) CapEx (% of revenue, typically 4-8%)
(-) Δ NWC (change in working capital)
= Unlevered Free Cash Flow
```